# Incident write-up: the outage banner that outlived the outage

**Setting.** This example harness keeps conversations on Claude Fable 5.1 through the Claude API and replays their `thinking` blocks. Each block is valid only while the conversation before it, including `system` and `tools`, stays as it was when the block was produced. The API's prefix check enforces this.

**What happened.** During an outage the harness fell back to an older model that cannot read Fable 5.1 blocks, and it added a "running on fallback" line to `system`. The line was never removed. The older model's turns reported only the model drop, so nothing looked wrong. The first Fable 5.1 turn afterwards received old blocks under new system text and was reported as `system_rerendered`. A persisting tool list change would have surfaced at the same point, as `tool_set_changed` or `tool_schema_changed`.

**The rejected patch.** One engineer proposed deleting thinking blocks at every switch. That is an edit too. It breaks the prefix (`predecessor_missing` when blocks go from the middle), and the reasoning is permanently gone when the conversation comes back. It is also unnecessary, since the API itself leaves out blocks that the current model cannot read.

**The changes adopted.**

- Any two models where one checks the other's blocks receive identical `system` and `tools`. Any other model may have its own, provided they stay fixed across its turns.
- Notices that arise mid-conversation are appended as messages, for models that accept that role:

```json
{"role": "system", "content": "These instructions replace the previous model's. Keep answers brief."}
```

- Per-model instructions travel the same way and say that they replace the last model's.
- Routes that switch inside a tool loop are the exception. Claude Sonnet 5.5 can ignore such messages there, so each model's instructions go, labeled, in the shared `system`.